**Why not bring the whole stack up at once after restoring a self-hosted Claude Managed Agents database?**

The restored records need correcting first, so the old server starts by itself and the sandboxes wait. Starting the sandboxes also permanently deletes the `/workspace` files of sessions created since the backup.

On Kubernetes, deploy only the server chart from the old archive's top directory:

```bash
helm upgrade cma-server kubernetes/server/chart --namespace cma-server -f cma-server-values.yaml --wait
```

With autoscaling, the usual `helm upgrade` doesn't start stopped servers, so follow the two steps for autoscaled servers. On Docker Compose, start just the server's service:

```bash
docker compose up --build -d cma-server
```

If the old release is earlier than 0.16.0, use its earlier service and command names from this step onward.